**Q: Which fields are allowed inside `platformOverrides`?**

It depends on the kind of `managedMcpServers` entry in Claude Desktop on 3P. `platformOverrides` holds per-operating-system replacements under `win32`, `darwin` and `linux`.

* A local entry, one with the `stdio` transport, can repeat `command`, `args`, `env`, `envHelper` and `envHelperArgs`.
* A remote entry or a web search entry can repeat `headersHelper` and `headersHelperArgs`.

Set `headersHelper` in an override only when the entry itself sets it too:

```json
{
  "name": "web-search",
  "server": "websearch",
  "provider": "exa",
  "headersHelper": "C:\\example\\auth.cmd",
  "platformOverrides": {
    "linux": { "headersHelper": "/opt/example/auth.sh" }
  }
}
```

Check the overrides carefully, because a mistake under any one operating system drops the server on all of them.